**Model gateways, AWS GovCloud and a feature to leave out**

If your self-hosted Claude Managed Agents server uses a model gateway or runs inference on Amazon Bedrock in AWS GovCloud, one capability should be omitted when sessions are created. On servers where it is in use, the agent issues each tool call directly and doesn't write a script to do it. The capability in question is async tools.